Knowing when an asynchronous Claude message batch has finished comes down to refreshing it periodically, for example once a minute, and checking its status. Progress can be logged along the way from `batch.RequestCounts.Processing`, the count of requests not yet done. In the Anthropic Go SDK for the Message Batches API, the refresh call is `client.Messages.Batches.Get` and the status to wait for is `anthropic.MessageBatchProcessingStatusEnded`.

```go
for batch.ProcessingStatus != anthropic.MessageBatchProcessingStatusEnded {
    fmt.Println("still processing:", batch.RequestCounts.Processing)
    time.Sleep(60 * time.Second)
    batch, err = client.Messages.Batches.Get(ctx, batch.ID, anthropic.MessageBatchGetParams{})
    if err != nil {
        log.Fatal(err)
    }
}
```